For a meditation app, Claude writes and runs code that produces chime sounds, looping background clips and cover art. The developer has started a spreadsheet to note which assets were machine-made and wonders whether the files could carry that information themselves.

On the Claude API, many of them already do. Supported image, video and audio files that Claude produces with the code execution tool carry signed C2PA Content Credentials when they are downloaded through the Files API. Files created by skills are included.

Getting a file with its credential means downloading it the usual way, here in Python, using the `file_id` from the response's `bash_code_execution_tool_result` block:

```python
file_content = client.files.download(file_id)
```

The credential can then be verified. Coverage is stated for supported file types in those three media categories on the Claude API, so other outputs may still need a spreadsheet row.